`https://platform.claude.com/docs/en/about-claude/models/optimizing-for-cost-and-intelligence.md` is the address of Cost Optimization, the Claude Platform page for lowering spend. Its material includes measured cost levers, the savings from caching and from batches, and cost-per-task comparisons across effort levels and across models. Budget controls and guidance on working with multiple models are covered there as well.